Stale, in the `customer-inquiry-intake` skill of Anthropic's Claude for Manufacturing plugin, is how an inquiry surfaces when the customer has not answered within the configured interval. The stale inquiry carries its provisional bid/no-bid recommendation and its still-open questions. The skill's rule is: "Stale is a visibility change, never a status change." It does not cancel, decline, close or no-bid an inquiry because a customer went quiet. The inquiry stays open, and the estimator decides whether to quote it with exclusions or drop it deliberately.